A tool that reads rate-limit entries for an organization or a workspace from the Admin API will find `group_type` missing on Claude API version `2026-10-21`. The field is also absent from the reply that comes back after a workspace's rate limits are set. In all of these cases the replacement is `group.type`.